Wherever the repository is cloned, and even when the skill is installed as a symlink at `~/.claude/skills/m5-onboard/`, the M5Stack app bundle in `buddy/device/` can still be found. The path is not tied to a fixed folder: it is worked out by taking `os.path.realpath(__file__)` and walking upward from the script's location. The script that does this is `install_apps.py`, which resolves `--src buddy` in the cwc-makers plugin's m5-onboard skill.